A birdwatching club's sighting summarizer locks its text box after someone presses Cancel and unlocks it when the cancellation shows up in the agent's feed. Occasionally the box stays locked, although the request went through without complaint.

The cancellation is a `user.interrupt` event in Claude Managed Agents, sent like this in TypeScript:

```ts
await client.beta.sessions.events.send(session.id, {
  events: [{ type: 'user.interrupt' }],
})
```

Normally the stream shows this event twice: with `processed_at` as `null` while it is queued, then with a timestamp once processed. The exception is a session paused at its budget. An interrupt sent then is accepted and ignored, and it never appears on the stream at all. A successful send therefore doesn't guarantee an echo, and the club's interface needs a way to unlock that doesn't depend on seeing the interrupt.